**Q: My app talks to Claude through the OpenAI SDK compatibility endpoint. Can I pass `inference_geo` there? If not, where does it work?**

That endpoint doesn't offer it. The `inference_geo` parameter, which chooses between `"global"` and US-only (`"us"`) model inference for a request, is unavailable through the OpenAI SDK compatibility endpoint.

Three platforms support it:

- the first-party Claude API
- Claude Platform on AWS
- Claude Models on Google Cloud (Anthropic managed)

To choose the geo per request, send a Messages API call (`POST /v1/messages`) on one of these platforms and use a Claude 4.6 or later model, because earlier models return a 400 error when the parameter is present. On Google Cloud, note the qualifier: the Anthropic managed offering supports the parameter, while it doesn't apply to the Google managed one.